A cloud-posture scanner needs each misconfiguration as a row with fixed fields. On Claude Mythos 5 it guaranteed this by obliging the model to call a `record_finding` tool. Claude Mythos 5.2 answers that request with a 400 error, because forced `tool_choice` (`any` or `tool`) is rejected.

Two replacements exist. The scanner can use `auto`, instruct the model explicitly to call `record_finding`, and mark the tool `strict: true`. Or it can use JSON outputs to get the fields.

Which applies depends on the organization. Where customer-managed encryption keys are in use, neither strict tool use nor JSON outputs is available for Claude Mythos 5.2. In that case the scanner keeps `auto` and the instruction, and its own code validates the tool input before writing a row.